Lumin is an extension listed in the plugins section of the Claude marketplace, where it carries the tagline "Smarter Workflows for Files and Signatures". Its listing describes the extension as a way for developers to build document workflows that are smarter and more automated. That description is the listing's own claim about what Lumin offers.